`expiresInSeconds`, the Claude Files API parameter that gives an uploaded file its expiry, is fixed at upload time. Once a file has been uploaded with this value through `client.files().upload(...)` in the Anthropic Java SDK (2.56.0 or later, no beta header), the expiry cannot be changed later. The file below keeps its expiry of 86,400 seconds from upload.

```java
FileMetadata temporary = client.files().upload(
    FileUploadParams.builder()
        .file(Paths.get("/path/to/doc.pdf"))
        .expiresInSeconds(86400L)
        .build());
```